**One request out, one response back, two models involved**

A single call to the Claude Messages API can involve a second model without the app sending anything twice. If the first model refuses, the API reruns the request elsewhere and hands back a single response that names the model that answered. An app opts in by adding a `fallbacks` field and including the beta `server-side-fallback-2026-07-01`. That beta value belongs on every request, including later turns of a conversation. The capability, currently in beta, is called server-side fallback.